**Avoiding full input price for repeated instructions in a Claude Code mod**

Suppose a Claude Code mod calls a model many times and each request begins with identical long text, like a set of instructions or some reference material. The mod can avoid paying the full input price for that text on every call. It marks where the unchanging text ends with a cache breakpoint; the Claude API then stores everything up to that mark, called the prefix, and subsequent calls read it from the cache. This is the Claude API's prompt caching, and a mod uses it through `$.model.complete` in the mods API.